**My agent compacts long sessions, supports plugins, and survives restarts. Does any of that affect what I record when testing preserved thinking?**

All three belong in your captures. On models with preserved thinking (for example Claude Opus 5.5 and later), rewriting something already sent to the Claude API invalidates the `thinking` blocks after the edit. Among the normal conversations you record, include:

- one long enough to trigger compaction or truncation;
- one in which a plugin or tool connects mid-session;
- one resumed from storage or after a restart.

Truncation, client-side compaction, a tool list that grows when a plugin connects, and a lossy round trip through your own message types are all known ways of changing earlier turns. Each case applies only where the product has it, so skip any that yours lacks.